**Q: I'm new to this. If I run /plugin-dev:create-plugin with only a vague idea, what happens first?**

The plugin-dev command starts with Phase 1, Discovery, whose output is a clear statement of the plugin's purpose and target users. When the purpose is unclear, Claude is told to ask you four things: what problem the plugin solves, who will use it and when, what it should do, and whether there are similar plugins to reference. Had your arguments already made the purpose clear, Claude would instead summarize its understanding and identify the plugin type, such as integration, workflow, analysis or toolkit. On either path, Claude summarizes its understanding and confirms it with you before moving on.